**Steering PR Steward's work on a single pull request**

Suppose you opened a GitHub pull request and are still writing its tests, but you want the lint failures handled. Claude Code's PR Steward, an agent that works on your pull requests in repositories where it's on, accepts that kind of direction in the pull request itself. Post a comment there that says what to do, for example:

```text
@claude only fix the lint failures. I'm still working on the tests.
```

The comment has to begin with `@claude`, and this method is for a pull request that you opened.